`@tool` in Python and `tool()` in TypeScript define tool functions in the Claude Agent SDK. After a move to Claude Managed Agents (beta), each such function is declared as a custom tool in the agent's `tools` list. The entry carries `type: "custom"`, a `name`, a `description`, and an `input_schema` written in JSON Schema. A weather tool is declared this way in Python:

```python
tools=[
    {
        "type": "custom",
        "name": "get_weather",
        "description": "Get the current weather for a city.",
        "input_schema": {
            "type": "object",
            "properties": {"city": {"type": "string"}},
            "required": ["city"],
        },
    }
]
```